**"Couldn't start the session — Claude doesn't have GitHub access to this project's repository". I connected GitHub already. What gives?**

Having a GitHub account connected isn't the only requirement. A Claude Code project (Projects are in public beta) reports this message before the thread starts, in any of three situations:

* The Claude GitHub App isn't installed on that repository.
* The Claude GitHub App is suspended.
* The Claude GitHub App isn't linked to the GitHub account you connected.

Click the button the message offers, such as **Install on GitHub** or **Select repositories**, and then ask Claude in the project conversation to start a new thread for the same work.